A podcast tool writes show notes through the Claude API. When a call fails with a 429, its code sleeps two seconds and tries again, and the second attempt often fails as well.

The Claude API states the wait itself. The `retry-after` response header holds the number of seconds to wait until the request can be retried, and earlier retries might fail. Given this illustrative header, the tool should pause 12 seconds:

```
retry-after: 12
```

The header isn't guaranteed, because not every 429 carries it. A 429 caused by the spend cap, the maximum an organization can spend on the API each calendar month, never includes `retry-after`. The developer therefore checks that the header exists before parsing it, and when it is absent, handles that case separately, including checking whether the monthly spend cap has been reached.